After adding a logging wrapper around all desktop actions, a developer on a game-testing team notices that her agent is now offered magnified views, which her driver never implemented. Before the wrapper, that tool was disabled.

The cause lies in how the Anthropic TypeScript SDK's beta computer toolset (`computer_toolset_20260801`) decides what is served. Normally, a tool that a `BetaAbstractComputerToolset20260801` subclass doesn't override is sent to the API as `enabled: false`. Her wrapper overrides `execute(ctx, name, input)`, the hook that runs around every call, and doing so marks every tool as served. The model is then offered all of them. She turns off each tool that she doesn't serve in `configs`:

```ts
const desktop = new MyDesktop(backend, {
  confirm,
  configs: { zoom: { enabled: false } },
});
```

`MyDesktop` is her subclass, `backend` reaches the desktop, and `confirm` is her approval callback.